**Q: Members keep requesting connectors in Claude Enterprise. I'd like an internal bot that shows the requests and lets IT say yes or no. What does its key need?**

Select two Connectors API scopes on the Enterprise Admin API key, and note that this API is in beta. `read:connectors` lets the bot see members' connector requests, plus your organization's connectors, what each custom role allows on them, and blocks. For the decisions themselves, add `write:connector_requests`, which approves and denies requests and also sets and removes blocks. Watch the spelling: the two names aren't symmetrical, since the write scope ends in `connector_requests`. You need both because the write scope doesn't cover read endpoints.